**Q: What does `shopping_agent_sdk` in Anthropic's commerce-agents repo actually do?**

It runs the repository's shopping agent, the customer-facing agent that a business embeds in its app, on the Claude Agent SDK. The package lives in `shopping-agent/runtime-agent-sdk` of `anthropics/commerce-agents` on GitHub. Work is split between two parts. The SDK handles the agent loop, caching and skill loading. The package supplies the agent's definition: the same static prompt, skills, tool contracts and executor that the sibling `runtime-messages-api` directory uses for the Messages API. It also adds a console for talking to the agent from a terminal.